Fatima inherited the Slack integration at a hospital supply company. She sees values for Claude's workspace settings and cannot tell which were set on the workspace and which came from somewhere else.

The Anthropic Terraform provider answers this with `sources`, a read-only attribute of the `anthropic_beta_claude_tag_slack_workspace` resource. For each setting, it reports the settings level that the value in `settings` comes from. It has one entry for each of six settings: `enabled`, `environment_id`, `guest_policy`, `instructions`, `model` and `reply_mode`.

Five of those entries name a single level. `sources.instructions` is a list, because several levels can contribute text. Fatima reads `sources.model` to learn where the model choice comes from and `sources.enabled` to learn which level decides whether Claude is on. Being read-only, `sources` is never written in the configuration; changes go in `settings`.